A search for `\Content` in PHP or `::Content` in Ruby finds the references to update when moving to Claude API version `2026-10-21`. The old names are `MessageParam\Content` and `BetaMessageParam\Content` in PHP, and `MessageParam::Content` and `BetaMessageParam::Content` in Ruby. PHPStan annotations change too, from `ContentShape` to `MessageContentParamShape`. Ruby SDK v2 gives system messages separate constants, `SystemMessageParam::Content` and `BetaSystemMessageParam::Content`. Apart from that Ruby case, the new names are `MessageContentParam` and, in beta, `BetaMessageContentParam`.